Sometimes the result of a Plugin version's content scan is unreadable at the moment a Claude Enterprise administrator tries to change the served version. If the organization has content scanning enabled, the request fails, and repeating it is a valid next step because the failure is retryable. The status code for this case is HTTP 503, returned by the Update Plugin endpoint of the Plugins API in place of the scan refusals that use 400 or 409.